**Locking down the MCP server allowlist in Claude Code**

To make the organization's managed allowlist of MCP servers the only one in force, an administrator needs the key built for that job, `allowManagedMcpServersOnly`. The similarly named `allowManagedPermissionRulesOnly` is easy to mistake for it, but turning that key on has no locking effect on the MCP server allowlist. An organization that wants both permission rules and MCP servers restricted in Claude Code sets both keys in managed settings.